**Choosing credentials for a Zoom RTMS integration**

The kind of credentials an RTMS integration uses follows from the Zoom product it streams from. For meetings or webinars, the answer is OAuth credentials, held by a General App. For Video SDK sessions, OAuth scopes are not used: the integration relies on an SDK Key and Secret belonging to a Video SDK App. The Zoom plugin's RTMS webhooks reference, in the anthropics/knowledge-work-plugins repository, calls this out as a key difference between the products.